Emergent was collaborating with Anthropic in four areas at the time of its customer case study: production performance benchmarking, multi-agent orchestration patterns, long-context optimization and real-world reliability metrics. Emergent builds autonomous coding agents with Claude, and the study says its testing and evaluation data helped Anthropic understand production applications, while model improvements directly enhanced the platform's capabilities.